A build engineer writes a shell alias on a Linux box that has no graphical desktop. The alias is meant to open Claude Code with a code review prompt already filled in. He runs it, the shell prompt comes back, and no window appears.

His alias opens a Claude Code deep link, a `claude-cli://` URL that starts Claude Code in a new terminal window:

```bash
xdg-open "claude-cli://open?repo=acme/payments&q=review%20open%20PRs"
```

The `xdg-open` command passes the URL to the registered handler. On Linux without a desktop environment, `xdg-open` may have nothing to dispatch the link to, so the command can run while nothing opens.

It is also worth ruling out an unregistered handler, which likewise leaves the link doing nothing. Start an interactive `claude` session on that machine, send any prompt, exit, and try again. If a script only needs Claude's output with no terminal window, Claude Code's non-interactive mode fits better.